Kwame, head of IT at a retail chain, wants to pause Claude's involvement in merge sign-off across the entire company while engineering leads settle their review process. He expects to resume in a month or two.

One control covers Claude Approvals, the GitHub pull request check that reports who still has to approve, for the whole Claude organization. Someone with an Owner role or the Claude Ship Admin permission goes to **Organization settings > Claude Ship** (claude.ai/admin-settings/claude-ship) and clicks **Block globally** in the **Approve** row. To resume, Kwame clicks **Allow policy files** in the same row.

The click is the third step of the shutdown. First come turning on stale-approval dismissal where GitHub requires approvals and removing **Claude Approvals** from required checks, and dismissing Claude's approving reviews on open pull requests comes last.